**Q: I heard fast mode is going away for Claude Opus 4.8 at the end of November. Is that right, and when was it announced?**

Yes, that's correct. Anthropic's changelog on claude.com marked fast mode for Claude Opus 4.8 as deprecated in an entry dated October 30, 2026, and gave November 30, 2026 as the date the feature ends for that model. That puts a month between the announcement and the removal. Fast mode here means the option a request turns on with `speed: "fast"`. The removal applies to fast requests sent to `claude-opus-4-8`, which return an error after November 30, 2026. The changelog names Opus 5.5 (`claude-opus-5-5`) as the model to migrate to for anyone who wants to keep using fast mode.